Midway through a job grading thousands of product photos' captions, the owner of a stock image marketplace asked whether a spending ceiling could be added now. The session had been created without one.

It can't: a session budget in Claude Managed Agents (beta, header `managed-agents-2026-04-01`) must be set when the session is created. The budget caps the session's spend, and that includes workflow runs, the background programs in which many agents work. Its amount is in cents, so "500" means $5.

For the next job, the developer sets a budget at creation. When the session reaches it, runs pause. Raising or removing the budget resumes the runs that it paused, with one exception: a run that an interrupt also paused does not resume this way. Workflow runs require the `multiagent_20261001` type, which Amazon Bedrock does not provide.